**Could someone show me a complete Python request that feeds a database result back into Claude's paused script?**

Here is a programmatic tool calling continuation with the Claude API's Python SDK. In this feature, Claude's code calls your tools from a code execution container (version `code_execution_20260120` or later). The variable `original_user_message` is your first message, and `assistant_message` holds the paused response's `text`, `server_tool_use` and `tool_use` blocks.

```python
client = anthropic.Anthropic()

response = client.messages.create(
    model="claude-opus-5-6",
    max_tokens=4096,
    container="container_xyz789",
    messages=[
        original_user_message,
        assistant_message,
        {
            "role": "user",
            "content": [
                {
                    "type": "tool_result",
                    "tool_use_id": "toolu_def456",
                    "content": '[{"customer_id": "C1", "revenue": 45000}, ...]',
                }
            ],
        },
    ],
    tools=[
        {"type": "code_execution_20260120", "name": "code_execution"},
        {
            "name": "query_database",
            "description": "Execute a SQL query against the sales database. Returns a list of rows as JSON objects.",
            "input_schema": {
                "type": "object",
                "properties": {
                    "sql": {"type": "string", "description": "SQL query to execute"}
                },
                "required": ["sql"],
            },
            "allowed_callers": ["code_execution_20260120"],
        },
    ],
)
```

The container ID comes from the paused response and is required. The last message may contain only `tool_result` blocks, and `tools` matches the original request.